**Late redirects from the lead still get read**

A lead agent may change its instructions just as a helper is wrapping up. If the helper reported straight away, the new direction would sit unread, because finished agents read nothing. The Claude Cookbook's Python recipe on multi-agent teams under latency pressure and budgets closes this gap in its agent loop, `run_agent`. There, messages that arrived during the helper's work are read first, and only afterward does the helper's final text go to the lead's inbox.